**Q: Curious about the opening moves. Before quote-build cuts any toolpaths in Fusion, does it check the model is the one that was approved?**

A: Yes, that comes first. The CAM path of the quote-build skill in Claude for Manufacturing, which times operations in Fusion, begins with an integrity check. It lists the bodies and sketches, and anything not in the geometry estimate's `bodies_after` / `sketches_after` fails the step. The same check is repeated after the CAM step. Next it makes one setup for each row in the estimate's `setups`, with stock and stock-to-leave set explicitly. Operations are then created in `op_seq` order, the operation sequence, because they cannot be reordered.